The "AI Meeting Data Layer" is the name that Grain's Claude marketplace listing gives to what Grain builds from a user's meetings. The listing describes three ingredients: transcripts, notes and enriched context. Grain, which captures and transcribes meetings, assembles this layer, and Claude is the one that uses it, in the listing's words "to power your work."